A newsroom fact-checking desk shows editors a running line such as "Found two sources, checking the date." The tool was built on the Claude API with Claude Mythos 5.1, and the engineering team is moving it to Claude Platform on AWS.

The running line comes from progress updates, notes Claude writes between tool calls, and the move requires a model change to keep them. Claude Platform on AWS supports the feature in beta on seven models: Claude Fable 5.2, Claude Fable 5.1, Claude Fable 5, Claude Opus 5.6, Claude Opus 5.5, Claude Sonnet 5.6 and Claude Sonnet 5.5. Neither Claude Mythos 5.2 nor Claude Mythos 5.1 is on that list.

After choosing one of the seven, the team keeps `thinking.display` set to `"updates"` in its Messages API requests and sends the beta `thinking-display-updates-2026-08-18` each time.